For a volunteer-run choir, Elin is putting together a small tool that shows each member their own upcoming Zoom rehearsals and profile. A template she copied asks for the right to manage meetings, users and recordings across the whole account, and she wonders whether all of that is necessary.

The Zoom plugin's OAuth scopes-architecture guide, in Anthropic's knowledge-work-plugins repository, recommends requesting only the minimum scopes (OAuth permissions) an app needs and avoiding broad admin access when it is not needed:

```javascript
// ❌ AVOID: Requesting broad admin access when not needed
scope: "meeting:write:admin user:write:admin recording:write:admin"

// ✅ PREFER: Request only what you need
scope: "meeting:read user:read"
```

The `:admin` level means account-wide access and requires an admin role to authorize. Scopes with no level, like `meeting:read` and `user:read`, reach only the user's own data and can be authorized by any user, which fits Elin's tool.